Telling archived vaults from the rest in the Anthropic Terraform provider comes down to a null check. In results from the `anthropic_beta_vaults` data source, a vault that is not archived has null in the String attribute that records its archive time, named `archived_at`. The two other time values on a vault are RFC 3339 timestamp strings, found in `created_at` and `updated_at`. The example sets `include_archived` to `true` so that archived vaults are returned.

```hcl
data "anthropic_beta_vaults" "all" {
  include_archived = true
}

output "archived_ids" {
  value = [for v in data.anthropic_beta_vaults.all.items : v.id if v.archived_at != null]
}
```